Getting Claude Code's review onto the pull request as a comment takes a separate step in the sample review workflow of `anthropics/claude-code-base-action`. Gated by `if: steps.code-review.outputs.conclusion == 'success'`, it reads and parses the JSON log whose path is in `steps.code-review.outputs.execution_file`, stores the extracted text in `review`, and makes the call below using `secrets.GITHUB_TOKEN`. The Claude Code Base Action README names this step "Extract and Comment PR Review" and builds it on `actions/github-script@v7`.

```js
if (review) {
  github.rest.issues.createComment({
    issue_number: context.issue.number,
    owner: context.repo.owner,
    repo: context.repo.repo,
    body: "## Claude Code Review\n\n" + review + "\n\n*Generated by Claude Code*"
  });
}
```